Token counting was added to the Claude API on November 1, 2024. It determines the total number of tokens in a message, and it does so before that message is sent to Claude. About six weeks later, on December 17, 2024, the Token counting API was among the features that became available without a beta header.